Dmitri's nightly script treats any non-200 answer as fatal. Last night it stopped after a request to clear a group's Plugin setting returned `503`, and he wants to know how the script should react next time.

The request went to the Remove Plugin Installation Setting endpoint of the Claude Enterprise Plugins API, `DELETE /v1/organizations/plugins/{plugin_id}/installation_settings/{target}`. When several installation-setting writes arrive for one Plugin at the same time, the server can reply `503` with `x-should-retry: true` instead of applying the removal. The right response is to pause for a second or two and then send the same removal again. If that repeat comes back as `404`, the setting is already gone, and the script can count the job as done. Sending a Plugin's installation-setting writes one at a time is the recommended way to issue them in the first place.